**Q: People keep asking me two kinds of things in Slack: "what does the runbook say" and "can you pull this number." Can Claude Tag take those over, and what must be connected?**

It can do both, each with its own connection (an external service an admin connects for the channel). For policy and runbook questions, Claude Tag answers along with the source document, and it needs a docs connection like Google Drive, Notion, or Confluence. For numbers, someone asks in plain language and Claude turns the question into a warehouse query plus a chart, which requires a data warehouse connection. Claude Tag is available on Team and Enterprise plans.